A pull request for a beekeeping-records app contains an admin credential pasted into a Python file, there only so that a script can print which Claude organization it is talking to. The reviewer asks for the secret to come out of the code.

The Python SDK's default client reads a Console Admin API key from the `ANTHROPIC_API_KEY` environment variable. With the key exported there, the script holds no secret at all:

```python
client = anthropic.Anthropic()

organization = client.organization.retrieve()

print(f"id: {organization.id}")
print(f"name: {organization.name}")
```

This Admin API call uses the `/v1/organizations/me` endpoint, which returns the organization that the credential belongs to, including its `id` and `name`. A Console Admin API key starts with `sk-ant-admin...`, and only organization members with the admin role can provision one. By default, sensitive actions in a Claude Console organization, such as inviting a member, need an `org:admin` access token instead.